# The lifecycle of a spend limit increase request in the Claude Enterprise Admin API

A spend limit caps how much usage credit a member of a Claude Enterprise organization can spend in a recurring period. When a member clicks "request more usage" in claude.ai, a spend limit increase request is created. The Claude Enterprise Admin API, in public beta for organizations on Enterprise plans with usage credits enabled, exposes it as a SpendLimitIncreaseRequest object.

The object's `type` is `"spend_limit_increase_request"` and its `id` starts with `slir_`. It records `created_at`, the submitting member as a `user_actor` in `actor`, and a `status` of `pending`, `approved` or `denied`. While the request is pending, `resolved_at` and `resolved_by` are `null`, and `spend_summary` shows the requester's live effective limit and period-to-date spend. That summary can be `null` if it couldn't be computed, and it is always `null` after resolution.

A member holds at most one `pending` request at a time. From there the request moves to one of two terminal statuses and stays there.

**Approved.** Three routes lead to `approved`:

1. An admin approves explicitly, which writes a per-user spend limit at the amount the admin supplies.
2. A different admin action makes usage credits available to the member, such as raising a seat-tier limit or enabling usage credit billing for the organization.
3. Anthropic support raises a limit on the organization's behalf.

**Denied.** The status `denied` means that an admin declined. Claude.ai then hides the request button from that member for 30 days, counted from `resolved_at`. The waiting period affects only the member's button: an admin can raise that member's limit directly at any time.